Kwame's Claude apps gateway has served Amazon Bedrock for months under an IAM role scoped to Bedrock. He adds an upstream for Claude Platform on AWS, reuses the role on the theory that AWS is AWS, and finds the requests aren't authorized.

The two services are separate. Claude Platform on AWS, the first-party Anthropic API on AWS infrastructure, runs in a separate AWS account from Amazon Bedrock. It signs SigV4 requests, AWS's signing scheme, for its own service name, `aws-external-anthropic`. A Bedrock-scoped IAM role therefore doesn't authorize it.

This is easy to miss because `auth: {}` on an `anthropicAws` upstream uses the same default credential chain as the Bedrock upstream. Kwame needs credentials authorized for the platform, or its API key in `auth.api_key`. The provider requires Claude Code v2.1.198 or later.